Prompt caching operates in two independent layers for the advisor tool, a beta Claude API feature in which an executor model consults an advisor model. On the executor side, the `advisor_tool_result` block caches like any other content block, so a `cache_control` breakpoint placed after it in a later request hits. On the advisor side, the `caching` field of the tool definition turns on caching of the advisor's own transcript:

```python
tools = [
    {
        "type": "advisor_20260301",
        "name": "advisor",
        "model": "claude-opus-5-6",
        "caching": {"type": "ephemeral", "ttl": "5m"},
    }
]
```